**Beta badge, Beta token, or no Connect tokens section**

A **Beta** badge, a **Beta token**, or a missing **Connect tokens** section on a tunnel's page in claude.ai marks it as a research preview MCP tunnel. Any one of the three is enough. For such a tunnel, the Claude Enterprise checks (connection search, tool call test, failure tracing) are valid only on release 3.0.0 or later. An install on an earlier release has two options: follow the upgrade from research preview, or get in touch with your Anthropic account team.